**Self-run ways to deliver settings**

Teams that prefer to run configuration delivery themselves for Claude Desktop on a third-party provider (3P) take on specific risks. A custom-built tool brings ongoing maintenance and versioning work, and any settings it puts in the local configuration file are open to editing by users. The self-hosted server option has an availability risk: an outage at launch leaves the app without an inference provider until service returns. Spreading it over several replicas or regions is therefore advised for a bootstrap server.